**Bug triage: three tickets, one paused subagent (self-hosted Claude Managed Agents)**

Three reports reached a platform team within minutes of each other in this illustrative case. All of them traced back to an operator who had paused a code-editing agent on the team's self-hosted Claude Managed Agents server.

**Ticket 1: "Our coordinator can't start sessions, and nobody paused it."** The coordinator, an agent that lists others as subagents, had the paused agent on its list. New sessions of such a coordinator get a `400` error with `error.details.error_code` equal to `agent_paused`. The reporter also noticed that one existing coordinator session had lost its sandbox. A pause ends the sandbox of a coordinator's session when the paused agent is running a command there. Resolution: expected behavior.

**Ticket 2: "Some requests to the agent succeed and others fail."** The failures were messages and tool confirmations, which the server rejects during a pause with the same `400` `agent_paused` error that it gives new sessions. The successes were tool results. The server keeps accepting those for a paused agent, with one exception: a request that also contains an interrupt. Resolution: expected behavior, and the client should handle `agent_paused`.

**Ticket 3: "Our Java service throws when it reads a session."** The service treated a session's `status` as a string. While an agent is paused, each of its sessions that hasn't ended returns `status` as an object shaped like the agent's status. The C#, Java, PHP, Ruby, and Rust SDKs can throw an error when code reads the field, which is named `Status` in C# and Go. Resolution: a real defect in the service, which has to allow for the object form.